Claude Haiku 5.5 assigns a higher token count than Claude Haiku 4.5 to a prompt that is copied over without edits. Its newer tokenizer, the component that splits text into tokens, produces approximately 30 percent more of them. As a rough illustration, a prompt of 10,000 tokens on Claude Haiku 4.5 would land near 13,000 on Claude Haiku 5.5. That number is an estimate only, since the content of the prompt determines the real increase. Recount the prompt to get the figure that applies to it.